A trip-planning service keeps each of Claude's answers together with the reasoning behind it. Before sending a traveler's follow-up, the backend needs the size of the whole exchange.

The token counting endpoint of the Claude API accepts such a conversation. In the Python SDK, the call sets `thinking={"type": "adaptive"}`, and the earlier assistant turn holds a `thinking` block, with its `signature`, followed by a `text` block. The function below takes the stored values and counts for Claude Opus 5.6:

```python
import anthropic

client = anthropic.Anthropic()

def measure(saved_thinking, saved_signature, saved_answer):
    response = client.messages.count_tokens(
        model="claude-opus-5-6",
        thinking={"type": "adaptive"},
        messages=[
            {"role": "user", "content": "Plan three days in Lisbon."},
            {
                "role": "assistant",
                "content": [
                    {
                        "type": "thinking",
                        "thinking": saved_thinking,
                        "signature": saved_signature,
                    },
                    {"type": "text", "text": saved_answer},
                ],
            },
            {"role": "user", "content": "Can you add a day trip?"},
        ],
    )
    print(response.json())
```

The response has the form `{ "input_tokens": 88 }`, with a number that depends on the request. Thinking from previous turns is counted on models that keep all prior turns; models that keep only the last turn have it stripped and uncounted.